The `archive` method of `$client->beta->vaults` belongs to the Claude Managed Agents (beta) part of the Anthropic PHP SDK. It archives a vault, the object that holds credentials for MCP servers. The vault's ID, a string with the `vlt_` prefix that `$client->beta->vaults->create` returned, is passed as a positional argument.

```php
$client->beta->vaults->archive($vault->id);
```